A grant-writing assistant reads funders' webpages while a nonprofit's draft proposal and a login token sit in its working folder. The developer wonders what could go wrong with open internet access.

With `unrestricted` networking in a Claude Managed Agents (beta) cloud environment, trouble can travel in both directions. Outward, whatever is in the sandbox can leave: files, tool outputs, and any credentials or secrets placed there, including that draft and token. Inward, the content the agent reads can steer it. A webpage, an API response or other fetched material may contain instructions, known as prompt injection, that change what the agent does next.

Switching to `limited` networking with the funders' hosts in `allowed_hosts` lowers these risks. If the funders cannot be listed beforehand, secrets and sensitive files stay out of the sandbox, and the agent gets only the credentials its task needs.